The advisor tool definition in the Claude API (beta) consists of a `type`, a `name` and a `model`. The `model` here is the advisor, the higher-intelligence model that the request's executor model consults for planning:

```json
{
  "type": "advisor_20260301",
  "name": "advisor",
  "model": "claude-opus-5-6"
}
```

Three more fields may be added or left out: `max_uses`, `max_tokens` and `caching`. Because Claude Opus 5.6 requires data retention, an organization that doesn't meet that requirement gets `400 invalid_request_error` with this definition and should name `claude-opus-5-5` instead.